**`anthropic.*` and `Anthropic.*` error names, decoded**

`anthropic.` is the prefix for Claude API exceptions in the Anthropic Python SDK, and `Anthropic.` is the prefix in the TypeScript SDK. The class names that follow the prefix are identical in both languages. The table gives the failure each name represents.

| Class | Raised for |
|---|---|
| `BadRequestError` | HTTP 400 |
| `AuthenticationError` | HTTP 401 |
| `PermissionDeniedError` | HTTP 403 |
| `NotFoundError` | HTTP 404 |
| `UnprocessableEntityError` | HTTP 422 |
| `RateLimitError` | HTTP 429 |
| `InternalServerError` | HTTP 500 and above |
| `APIConnectionError` | Network failure |